Primary Owner and Owner are the Claude Team roles that can claim the plan's included Claude API credits. On Claude Max or Ultra, the subscriber makes the claim. A second role is required in every case: Admin or Billing in the Claude Console organization being linked. If no Console organization exists yet, it can be created first at platform.claude.com or during the claim flow.